To pick a hashing format, an event-ticketing company's script uses a shortcut: records of Anthropic's access with a profile ID get the new format, and all others get the old one. Recent records without a profile ID have started failing.

The shortcut misreads how the Access Transparency transparency log (beta, Compliance API) assigns versions to its leaves, the hashed entries that represent events. After an organization's log begins writing a version such as `0x02`, every new leaf gets that version until the log moves to the next. This holds even for an event with none of the optional fields, so an event lacking `user_profile_id` can still be a `0x02` leaf. Leaves written earlier never change and keep their version permanently, which lets one log mix versions. For an event with no optional field, the script should rebuild the entry under every version and accept a match on any.